**`Paginate` or `Next`: which should I reach for when listing message batches with the Anthropic C# SDK?**

That depends on whether you think in items or in pages. Methods that return paginated lists, `client.Messages.Batches.List` among them, support both styles.

Auto-pagination uses the `Paginate` method. You receive results item by item across all pages, and the SDK fetches additional pages as they're needed. Pick it when you simply want every batch.

Manual pagination works one page at a time. The `Items` property holds the current page's results, `HasNext` tells you whether another page exists, and `Next` requests it. Pick it when your code should decide when, or whether, the following page gets requested.